The registry is the wrong place to look up the chart version and digests for a Claude Enterprise MCP tunnel. Older signed releases pass the cosign signature check as well, so a digest taken from there can verify without being current. Use the MCP tunnel releases page for the chart version and the three digests. The same page gives the new value for `--certificate-identity-regexp` if the signing identity changes.